A news aggregator written in C# calls the Claude API for two jobs: answering reader questions and tagging thousands of headlines overnight. The tagging calls crowd the trace view, and the developer cares only about the reader questions. He is thinking of writing a filter to discard the unwanted records afterwards.

The Anthropic C# SDK can turn off its OpenTelemetry spans, the trace records of its operations, for a single client. Setting `OpenTelemetry = false` at construction does it:

```csharp
// Reader questions.
AnthropicClient client = new();

// Overnight tagging: spans off.
AnthropicClient quietClient = new() { OpenTelemetry = false };
```

He sends the tagging requests through `quietClient` and the reader questions through `client`. Because the switch applies to one client, the tracer provider can keep its `AddSource("com.anthropic.sdk.csharp*")` subscription and go on collecting spans from the other client.